A person on a Free, Pro or Max plan who lets their chats and coding sessions be used to improve Claude is not contacted, profiled or marketed to on the basis of that data, and the data is not sold to a third party. People whose personal data turns up incidentally in training data receive the same assurance. Both commitments come from Anthropic's account of how it handles personal data in training Claude models.